**Knowing the scope before approving an edit to shared data**

Noor coordinates volunteers for a food bank and has Claude Code maintain a published sign-up page. When Claude wants to change the data behind it, she would like to know how many records are involved and who can see the page before she says yes.

Claude Code 2.1.268 (September 10, 2026) changed the terminal's artifact data-edit permission prompt, the request shown before Claude edits an artifact's data. It became a card showing the document count and who can open the artifact. Noor reads those two items on the card and then decides.

Her co-organizer, who uses the VS Code extension, noticed a related change in the same release: some artifact permission prompts there began omitting the "don't ask again" choice, matching the terminal. This applied to some artifact prompts, not all of them.